**Questions and Answers on Quartr's Claude Marketplace Listing**

**How does Quartr position itself?**
In its Claude marketplace listing, Quartr says that it is the first-party data layer for institutional finance. It describes what it offers in these words: "Everything said and published by public companies, structured for AI and delivered in real time."

**What work is it meant for?**
The listing presents Quartr as ideal for three kinds of work: financial research, investment analysis, and the building of data-driven workflows on institutional-grade public company data.

**Does the listing say anything about quality?**
It does, in one short statement. Quartr claims that its reliability and timeliness are best-in-class. The claim belongs to Quartr's description of its own service.

**Which of the plugin's tools are named for companies?**
There are four. One begins with search (`search_companies`), one begins with get (`get_company`), and two begin with list (`list_companies` and `list_related_companies`).

**Is any tool named for financial data?**
Yes. The Quartr plugin's tool list includes `get_financials`.

**What keyword tools does the plugin list?**
Three names refer to keywords. They are `list_keywords`, `create_keyword` and `update_keyword`.

**How do these groups compare in size?**
The company group has four tools, the keyword group has three, and `get_financials` stands alone. Together they account for eight of the 24 tools that the Quartr plugin lists in the Claude marketplace.